**So with the "advisor strategy," Claude Fable 5 does the task and a small model gives it tips along the way?**

The roles run the other way. In the advisor strategy, a model orchestration pattern that Anthropic presents in its webinar "Building on the Claude Platform: Claude Fable 5 and model orchestration patterns," the smaller, cheaper model does the work, and Claude Fable 5 sets the strategy. Fable 5 is therefore the advisor. According to Anthropic, this arrangement often matches frontier-level results at a fraction of the token cost. The word "often" is part of the claim, so Anthropic is not promising that the pattern matches frontier-level results on every task.